The rollback rules for grants apply to self-hosted Claude Managed Agents deployments that use workload authorization grants. Operators of such deployments read these rules before they restore a database backup, the operation that replaces the current database with a backed-up one. The reason is that a restore can remove the grants' credentials. The order matters here: the rules come first, and the restore steps come after.